Interface font is the setting that changes the typeface of the Claude app's interface. It is located in Settings > Appearance, or in Settings > General in the older Settings layout. A separate setting, Response font, decides whether Claude's responses use the same font that was picked for Interface font.